**Q: A colleague told me the more impressive and detailed the persona I give Claude, the better the answers. Should I go all in?**

Anthropic advises against it. Giving the model a persona is role prompting, which defines an expert persona or perspective in the query, as in "You are a financial advisor." The article "Best practices for prompt engineering for 2026" (November 10, 2025) grants that this can be effective, but it says modern models are sophisticated enough that heavy-handed role prompting is often unnecessary.

It also warns that overly specific roles can limit the AI's helpfulness. In its comparison, "You are a helpful assistant" is often better than "You are a world-renowned expert who only speaks in technical jargon and never makes mistakes."